A `RuntimeError` or `LoadError` naming a gem to install is how the Anthropic Ruby SDK reports that an optional integration is missing. It arises inside the helper that needs the gem, because `aws-sdk-bedrockruntime`/`aws-sdk-core`, `googleauth` and `mcp` are loaded lazily there rather than counted as runtime dependencies. The runtime dependencies number four, each pinned to a version range in the gemspec, and they are exercised across versions by `dependency-versions.yml`.